An app might send text only for several turns and then attach the conversation's first image. In Claude API prompt caching, going from no images to images, or the reverse, invalidates the messages cache. Two tool settings have that same effect when their values change: `disable_parallel_tool_use` and `tool_choice`. Placing cache breakpoints before the variation point is worth considering if `tool_choice` can't stay fixed for the whole conversation.